**Q: I've written a fair amount of ESP32 Bluetooth code. In claude-desktop-buddy, I take it `ble_bridge.cpp` does the JSON parsing as well as the radio side?**

The JSON parsing is in a different file. Anthropic's claude-desktop-buddy firmware splits its communication code across three files in `src/`. `ble_bridge.cpp` implements the Nordic UART service with line-buffered TX/RX (transmit and receive). `data.h` handles the wire protocol and JSON parsing. `xfer.h` is the folder push receiver; the Claude desktop app streams a character pack folder to the device over BLE.

```
src/
  ble_bridge.cpp — Nordic UART service, line-buffered TX/RX
  data.h         — wire protocol, JSON parse
  xfer.h         — folder push receiver
```

The repository's `REFERENCE.md` documents the service UUIDs, JSON schemas and folder push transport.